Switching a Kubernetes install of self-hosted Claude Managed Agents from the standard `runc` runtime to a sandboxed one, gVisor or Kata, leaves earlier sessions still on `runc`. Ending them takes two actions in a fixed order. Copy out the files worth keeping first, because the second action deletes the sessions' `/workspace` volumes. That second action is to archive the sessions.